**Q: Setting up the self-hosted Agent Proxy for Claude Code, and it rejects my certificate authority with "omits CertSign". Earlier it said "the CA's key must be RSA". Is there one fix for these?**

Yes, they share a fix. These certificate authority (CA) errors during setup are all handled the same way:

* `not a CA`
* `lacks a subject key identifier`
* `omits CertSign`
* `the CA's key must be RSA`
* `combined CA PEM`

Follow the procedure for replacing the Agent Proxy's serving CA, with one difference from a normal replacement: use only the two new `interception-ca` files that it produces, not the other files.